**Agent keeps reading a mangled local memory file**

*Earlier in the session our agent ran a shell one-liner that garbled a file from a read-only memory store. It still sees the garbled text. What resets it? Claude Managed Agents, self-hosted sandbox.*

Two events do. The first is a new version of that particular memory arriving in the store: the worker, your process that syncs stores to disk, overwrites the file with that version at its next sync. The second is the worker finishing with the session, at which point it removes the store's directory altogether.

Until one of those happens, the file stays as the shell command left it. The garbled text never reaches the store, since nothing is uploaded from a store attached with `access: "read_only"`. Memory stores in self-hosted sandboxes are in beta.